Each answer in a science-museum kiosk shows a footer naming the model that wrote it. The kiosk calls `claude-fable-5-2` with the Claude API's beta `fallbacks` parameter, which re-runs a declined request on another model. The developer updates the footer only when `response.content` holds a `fallback` block, and some footers come out wrong.

Those are sticky turns: the fallback model serves them, yet they carry no `fallback` block. The signal that also covers them is an entry of type `"fallback_message"` in `response.usage.iterations`. Pair it with `stop_reason`, since the fallback model can itself refuse. In the TypeScript SDK:

```typescript
const fallbackRan = (response.usage.iterations ?? []).some(
  (entry) => entry.type === "fallback_message",
);
if (fallbackRan && response.stop_reason !== "refusal") {
  console.log(`Served by ${response.model}`);
}
```

When both conditions hold, `response.model` names the model that served the response, and the footer can print it.